C2SP signed note is one of two specifications that determine the wire formats of the Access Transparency transparency log, which Anthropic offers in beta through the Compliance API. It is published at https://c2sp.org/signed-note. Its partner is C2SP tlog-tiles, published at https://c2sp.org/tlog-tiles. Between them, the two documents cover the log's checkpoints (signed commitments to all entries so far), its tiles, and its entry bundles. Endpoints and response shapes for the log can change while the beta lasts.